A data engineer at a translation agency realizes, minutes after submitting a large job to the Claude API, that he uploaded the wrong set of files. His instinct is to wipe the job out immediately with a single delete call while it is still running.

The job is a Message Batch, and the Message Batches API does not allow that shortcut. Message Batches can only be deleted once they've finished processing, so an in-progress batch has to be canceled first. The order of operations is:

1. Cancel the in-progress Message Batch.
2. Once the batch is no longer processing, send `DELETE /v1/messages/batches/{message_batch_id}` with that batch's ID.

His cleanup script therefore needs two paths: finished batches go straight to the delete request, and batches still in progress get the cancel step before it.